Data bound for an undocumented endpoint might already be raw bytes, sit behind a reader, or exist as a Go value. The Anthropic Go SDK handles each: send a `[]byte`, an `io.Reader`, anything serializable with `encoding/json`, or one of the library's "...Params" structs. On the way back, collect the reply as an `*http.Response`, a `[]byte`, a library-defined model, or an `encoding/json` deserializable object. These fill the `params` and `result` arguments of a call such as `client.Post`.

```go
params := strings.NewReader(`{"my": "object"}`)
var result *http.Response
err := client.Post(context.Background(), "/unspecified", params, &result)
```